**Does the Claude Tag `model` field need a full model ID? And what runs if it's empty?**

A full ID isn't required. The `model` setting in the Claude Tag API (beta, Claude Enterprise only) takes either a model ID or a model line such as `opus`, up to 128 characters, as long as your organization can use it with Claude Tag:

```json
{"model": "opus"}
```

It sets the default model for both new and running sessions. The nearest level with a value wins, checked in the order Slack channel, workspace, organization Slack defaults. If none of them sets a model, the value is `null`, which means the product's default model.